# "Why is it missing?" Four causes in Claude Code

When a file, connector or feature doesn't show up in Claude Code, one of these December 2026 changes may explain it.

## An @-mentioned file isn't attached
An @-mention attaches a file to your prompt. Version 2.1.354 (December 21, 2026) changed @-mentions to leave out some symlinks that lead outside the project.
*Fix:* add a `Read` allow rule for the file that the symlink leads to. The rule concerns the destination file.

## A connector is skipped in a cloud or Remote Control session
These sessions already skipped a connector with a reserved name, such as `workspace`, at startup. Version 2.1.354 extended the skip to the moment the connector list updates.
*Fix:* rename the connector.

## Project files on a Windows network share don't load
On Windows, version 2.1.354 changed project agents, commands and `.mcp.json` files that link to a network share so that they load once the folder is trusted.
*Fix:* check whether you have trusted the folder.

## Claude in Chrome is unavailable
Your organization's policy may disable it. Version 2.1.353 (December 18, 2026) added a Claude in Chrome section to `claude doctor` that shows when this is the case and names the policy key.
*Fix:* run `claude doctor` and read the key it reports.

Each entry depends on the installed version, which `claude --version` prints.